Working Group (WG) Leads in the Model Context Protocol (MCP) project have two powers over SEPs, the project's numbered proposals, under SEP-2148 (MCP Contributor Ladder, created 2026-01-15, status Final). Like Maintainers, they may sponsor SEPs. They may also triage SEPs in their scope area, and triage includes closing a SEP that does not fit the working group's roadmap. A closure needs a documented rationale, and the SEP's authors may appeal it to Core Maintainers.